`BetaClearThinking20251015Edit` is one of two edit strategy classes for context editing in the Anthropic Java SDK, and `BetaClearToolUses20250919Edit` is the other. Either strategy reaches a Claude API request by way of a `BetaContextManagementConfig`, which is supplied to `.contextManagement(...)`. Context editing is in beta, so the request uses `client.beta().messages()`.

```java
.contextManagement(BetaContextManagementConfig.builder()...)
```

The `...` marks the remaining builder calls, where the edit strategy is configured.